**Two checks before pushing a new policy file**

Dev, a security engineer at a logistics company, has drafted a one-line policy to silence plugin automation on remote servers. His organization also distributes automation of its own through central policy, and he plans to ship the file tonight.

The file is Claude Code managed settings, which is the right way to keep plugin hooks off hosts in Claude Desktop SSH remote sessions. Two effects need review first.

One concerns `disableAllHooks`: it also stops the hooks in the managed settings of the device or host where it is set, so Dev's centrally distributed hooks would stop there too. `allowManagedHooksOnly` and, on a host, `disableSideloadFlags` are the other available keys.

The other concerns existing policy. New managed settings can replace Claude Desktop's policy, including the sandbox, so Dev should follow the procedure "Add a key to Claude Code managed settings."